**Conference Room Connector scopes in Zoom's classic OAuth list**

The Zoom plugin for Claude, kept at `partner-built/zoom-plugin` in the GitHub repository anthropics/knowledge-work-plugins, includes a reference of classic OAuth scopes in its oauth skill. The reference is drawn from https://developers.zoom.us/docs/integrations/oauth-scopes/. A scope is a named permission that an app holds, and each entry gives the scope's name, a short description and its associated APIs. One group of entries covers the Conference Room Connector, abbreviated CRC.

`crc:read:admin` is a small entry. Its description is "View and manage CRC configuration", and its only associated API is Get participant identifier code.

Three scopes govern the Cisco/Polycom room account setting. `crc_account:read:admin` is paired with Get Cisco/Polycom Room Account Setting, and `crc_account:write:admin` with Update Cisco/Polycom Room Account Setting. The third, `crc_account:master`, applies to all sub accounts and lists both the Get and the Update API.

Managed rooms and room templates follow the same three-part layout. With `crc_rooms:read:admin`, an app views all managed Cisco and Polycom rooms information through four APIs: Get a Managed Room, List Managed Rooms, Get a Room Template and List Room Templates. The entry for `crc_rooms:write:admin` lists the six APIs that create, update and delete a managed room or a room template.

For sub accounts, `crc_rooms:master` views and manages a sub account's managed Cisco and Polycom rooms information. Its ten associated APIs are the read list and the write list together: create, get, list, update and delete, for managed rooms and for room templates.